**Reading a `pause_turn` continuation line by line**

This listing uses the Anthropic Python SDK, the Claude Messages API and the model `claude-opus-5-6`. It runs a web search, has no container ID to send, and does not enable the Resumable Messages beta.

```python
response = client.messages.create(
    model="claude-opus-5-6",
    max_tokens=4096,
    tools=[{"type": "web_search_20250305", "name": "web_search"}],
    messages=[{"role": "user", "content": "Search for latest AI news"}],
)

if response.stop_reason == "pause_turn":                        # A
    messages = [
        {"role": "user", "content": "Search for latest AI news"},  # B
        {"role": "assistant", "content": response.content},        # C
    ]
    continuation = client.messages.create(
        model="claude-opus-5-6",
        max_tokens=4096,
        messages=messages,
        tools=[{"type": "web_search_20250305", "name": "web_search"}],  # D
    )
```

**A.** Web search is a server tool, one that the API runs inside its server-side sampling loop. `pause_turn` reports that the loop used up its iterations, of which each request gets 10 by default. If Claude had stopped to call a tool that your code runs, the value would be `tool_use` and this branch would be skipped.

**B.** The earlier messages are kept in the new request.

**C.** The paused response's `content` goes in unchanged, under the `assistant` role. If it contains a `server_tool_use` block with no result block yet, that block stays. This message is the last one in the list, because no user message may follow it.

**D.** The `tools` value matches the first request.

One item is absent because this example does not need it. When a paused response includes a `container`, the continuation also sends that container's ID back, which lets the turn keep its files.

Requests that enable Resumable Messages continue differently: they use the paused response's resumption token.